**Q: Minimal code for a Claude Code mod that styles messages in the Desktop app's Code tab? And how do I see why it fails?**

Define a `style` object and pass it to `$.theme.set` in a `session.start` hook. This JavaScript sets a serif font and puts your messages in rounded blue bubbles with white text:

```javascript
const style = {
  Text: { fontFamily: ['serif'], fontSize: 15, lineHeight: 22 },
  UserMessage: { backgroundColor: '#1d5fd1', color: '#ffffff', radius: [18, 18, 4, 18], padding: 12 },
}

export function register(on) {
  on('session.start', async ($, e, next) => {
    try {
      await $.theme.set({ style })
    } catch (error) {
      $.ui.log(error.message)
    }
    return next(e)
  })
}
```

The `try`/`catch` answers your second question: if `$.theme.set` rejects the style, `$.ui.log` writes the error to the transcript. Message styles need Claude Code v2.1.329 or later in the Code tab, and the terminal, VS Code extension, and mobile app show messages unstyled.